**My request deadline fires while Claude is still reasoning**

*I start one timer when I open a Claude API stream and abort when it expires. Worked for months, and now long-thinking requests trip it. Is the stream dead?*

Your own timer may be what ends it. A client or proxy timeout can cut off a stream while Claude thinks. Two remedies exist: restart the timer on every stream event, or raise the timeout. Since the timer can belong to your client or to a proxy, check both.

Reset on every event, and not only on visible text. On Claude Opus 5.6 and Claude Sonnet 5.6, each thinking summary arrives after the reasoning ends, so a stretch without thinking text is expected and the stream should stay open.